**Q: My understanding is that the memory you get from `make_options` in `merchant_agent_sdk` only lives in RAM, so for anything durable I have to set it up myself. Correct?**

That's right. In Anthropic's commerce-agents repository, the toolset returned by `make_options` holds three things: the session's provenance state, the approval marks for staged changes, and a `MemoryStore` that is in-memory. A host with durable memory constructs the toolset itself, passing its store as `MerchantToolset(memory_store=...)`, and then builds the Claude Agent SDK options the way the package's `agent.py` does. Use `agent.py` as the reference for that second step.